**What an MCP sampling message can carry**

Written text, pictures, sound, a model's tool call and the outcome of that call can all travel in messages that a Model Context Protocol (MCP) server exchanges with the client's LLM. The feature is called sampling, and protocol version `2026-07-28` marks it as deprecated. Each kind of data is a content block identified by its `type`: `text`, `image`, `audio`, `tool_use` or `tool_result`, in that order. Not every combination is allowed, since mixing tool results with other content types in one user message is invalid.